# Worked Example: Deconvolving a Tissue Sample with `deconvolve_spatial`

A researcher has Visium spatial data in `adata_spatial` and an annotated single-cell reference in `adata_sc`. Each Visium spot can contain several cells, so the goal is deconvolution, meaning an estimate of cell type proportions at every spot. The spatial reference of the scvi-tools skill in the Bio-Research plugin (`anthropics/knowledge-work-plugins`) wraps the DestVI workflow in one function with this signature:

```python
def deconvolve_spatial(
    adata_spatial,
    adata_ref,
    cell_type_key="cell_type",
    n_latent=20,
    max_epochs_ref=200,
    max_epochs_spatial=500
):
```

Here `adata_ref` is the single-cell reference with cell type annotations, and `cell_type_key` names the column of `adata_ref.obs` that holds those labels. The researcher keeps the defaults:

```python
adata_spatial, ref_model, spatial_model = deconvolve_spatial(
    adata_spatial,
    adata_sc,
    cell_type_key="cell_type"
)
```

Inside the call, both datasets are cut down to the genes they share, and a `counts` layer is copied from `X` wherever it is absent. The function trains `scvi.model.CondSCVI` on the reference, creates the spatial model with `scvi.model.DestVI.from_rna_model(adata_spatial, ref_model)`, trains that model and calls `get_proportions()`.

Three objects come back: the annotated spatial AnnData, the CondSCVI reference model and the DestVI spatial model. The returned `adata_spatial.obs` has one `prop_{cell type}` column per reference cell type, along with a `dominant_type` column.

To view four proportions next to each other, the researcher draws a 2 by 2 matplotlib grid and plots one cell type per panel with squidpy (`sq`):

```python
import matplotlib.pyplot as plt

cell_types = ['T_cell', 'Tumor', 'Fibroblast', 'Macrophage']
fig, axes = plt.subplots(2, 2, figsize=(12, 12))

for ax, ct in zip(axes.flat, cell_types):
    sq.pl.spatial_scatter(
        adata_spatial,
        color=f'prop_{ct}',
        ax=ax,
        title=ct,
        show=False
    )

plt.tight_layout()
```